**Q: What does `built_in_browser_data_import_enabled` refer to? It turned up in our Compliance API results and I don't recognize it.**

It concerns the browser built into the Claude desktop app. An organization setting lets members import cookies and site data from other browsers into that built-in browser, and `built_in_browser_data_import_enabled` is the type that the Claude Compliance API uses when the setting is changed for the organization.

The entry is an item in the `updates` array of a `ClaudeOrganizationSettingsUpdated` activity, which `GET /v1/compliance/activities` returns. Its object name is `BuiltInBrowserDataImportEnabled`. Compare `previous_value` with `current_value` to see the direction of the change; each is optional and holds a boolean or null. What the entry describes is a change to the organization's setting, not a member's import.